The route that a Cowork request takes to an outside service depends on what makes it. Traffic over your computer's own network connection, outside the virtual machine (VM), comes from desktop extensions and local Model Context Protocol (MCP) servers, which run on your machine. Traffic that usually passes through Anthropic's servers on its way to the service comes from connectors, which Claude Desktop also handles outside the VM. If your organization runs Claude Desktop with its own model provider, connector traffic goes straight from your computer to each service.